Claude Mythos models match the corresponding Claude Fable versions in Message Batches API pricing. Mythos 5.2 costs $4 for input and $20 for output per MTok (million tokens), and Mythos 5.1 and Mythos 5 cost $5 and $25. Their availability is limited, however: only organizations verified through one of Anthropic's verification programs, such as the Cyber Verification Program, can use them. An organization requests access by applying to the program that covers its use case.